**When Claude Code says the default model "isn't listed"**

A startup exit in Claude Code can report that the default model is missing from an allowed list:

```text
Claude Code can't start: your organization allows only the models listed in "availableModels", and none of them can be used as the default model (claude-opus-5-5 isn't listed). Ask your administrator to update "availableModels".
```

The session was going to run on the Default model option, but the organization permits only certain models, and none of them works as the default. This wording points to a managed `availableModels` list combined with `availableModelsMatch` set to `"exact"`.